An agent's `multiagent` setting needs review before self-hosted Claude Managed Agents 0.20.0 gives way to a redeployed older release. If its type is `multiagent_20261001`, the older release either refuses the agent's sessions or drops its subagents. The remedy depends on the agent:

* An agent with subagents gets the type `coordinator`.
* An agent without subagents has `multiagent` removed.

Both edits are made while 0.20.0 is still running.